**We load MCP tools lazily to speed up startup. Does that clash with preserved thinking on the Claude API?**

It does if the `tools` list changes after the first request. A late plugin or MCP server, a disconnected provider or a permission change can each alter the list, and replayed `thinking` blocks then fail the check that the earlier conversation is unchanged. The break is called `tool_set_changed`.

The simplest cure is to declare the full tool set at the start. For a tool that really arrives late, append it with `defer_loading: true`, which is safe while nothing references it, and announce it with a `tool_addition` in an appended `role: "system"` message. Never append it as a regular tool. Models without mid-conversation system messages, such as Claude Sonnet 5, don't accept `tool_addition`.